Lucia owns a bakery and asks Claude to draft a pitch to a wholesale buyer, along with a projection of monthly sales. She may send the pitch and plan around the numbers, so she wonders whether anything in her plugin is meant for that moment.

The Document Skills plugin in the Claude marketplace includes discernment-nudge. Its description places it after Claude gives a substantive answer or draft that the user may act on. The examples it names include advice or recommendations, drafted artifacts such as goals, plans, pitches, proposals or emails, and estimates or projections.

Two conditions are stated: the answer or draft is substantive, and the user may act on it. Lucia's pitch is a drafted artifact and her sales figure is a projection, so both fall among the cases that discernment-nudge lists. The skill applies once Claude has given them.